**Quality Assurance Compared with Quality Control in Protocol Section 10.8**

In the anthropics/life-sciences repository, the clinical-trial-protocol skill's file `04-protocol-operations.md` allots about 40 lines to Section 10.8 Quality Assurance and Quality Control. Section 10.7 Clinical Monitoring has the same allotment, while Section 10.9 Data Handling and Record Keeping gets about 60 lines. Section 10.8 separates two kinds of procedure.

| | Quality assurance (QA) | Quality control (QC) |
|---|---|---|
| Components | Standard operating procedures (SOPs), training, audits | Edit checks, queries, deviation tracking, metrics |
| Form of review | Periodic sponsor QA audits of sites and FDA inspections, for cause or routine | Metrics tracked over time and reviewed at study team meetings |

QA starts with sponsor SOPs and site SOPs, and training on them is required. All investigators and coordinators attend the site initiation meeting. Training also covers the protocol, the electronic case report form (eCRF), ICH-GCP (good clinical practice) for all study staff, and administration of the intervention, especially for devices. Sites keep their study files inspection-ready.

QC relies on automated range, consistency and logic checks in the eCRF, together with query management and resolution. Every protocol deviation is documented and tracked, and recurring ones call for corrective and preventive actions (CAPA). The named metrics are query rates, deviation rates, enrollment rates and monitoring findings.

Section 10.9 describes the query cycle in more detail. The system raises automated queries for missing or inconsistent data, and monitors add manual ones. The site corrects the data or provides an explanation, and a monitor or data manager closes the query after review. The database passes through user acceptance testing before go-live, and it is locked for analysis after all queries are resolved and monitoring is complete.